An accountant building a bookkeeping assistant keeps pasting the same month-end checklist into every conversation with Claude. She wants to save it once and have Claude pick it up when needed. An Agent Skill fits: it is a reusable package of instructions and optional resources that Claude loads on demand.

Every Skill needs a file called `SKILL.md`. It opens with YAML frontmatter between two `---` lines, holding the two required fields, `name` and `description`. Markdown follows, typically a title, step-by-step instructions and concrete examples:

```markdown
---
name: month-end-close
description: Walks through the month-end bookkeeping checklist. Use when the user asks to close the books.
---

# Month End Close

## Instructions
1. Reconcile each bank account.
2. List unmatched entries.

## Examples
"Close the books for March."
```

Her checklist steps go under `## Instructions`, and sample requests go under `## Examples`.